**How the claude-for-legal repository is organized**

The GitHub repository anthropics/claude-for-legal is a Claude Code plugin marketplace. It holds twelve first-party legal plugins, among them commercial-legal and privacy-legal, along with one vendor plugin (CoCounsel) and five managed-agent cookbooks. Its root CLAUDE.md points out that most work in the repository is editing prompt content (skills, agents, hooks), plugin metadata or cookbook config, not application code.

The marketplace manifest, `.claude-plugin/marketplace.json`, carries one entry per plugin. Each first-party plugin has its own directory with these parts:

| Path inside the plugin | Purpose |
| --- | --- |
| `.claude-plugin/plugin.json` | plugin manifest: name, version, description, author |
| `.mcp.json` | MCP servers the plugin connects to |
| `CLAUDE.md` | practice-profile template |
| `README.md` | per-plugin docs |
| `skills/<name>/SKILL.md` | one skill per directory |
| `agents/<name>.md` | subagent definitions |
| `hooks/hooks.json` | hook config, an empty stub in most plugins |

The per-plugin `CLAUDE.md` is easy to misread. It is not loaded as project context when the plugin is installed. It is a template, which the `cold-start-interview` skill copies to `~/.claude/plugins/config/claude-for-legal/<plugin>/CLAUDE.md` on the user's machine. `claude plugin validate` warns about this, and the warning is expected; moving the content into a skill is not the right response.

Four other top-level areas complete the layout. Vendor-maintained plugins live in `external_plugins/<vendor>/`. Each Managed Agents cookbook sits in `managed-agent-cookbooks/<name>/` with an `agent.yaml`, a `subagents/` directory and `steering-examples.json`. Shared templates (company-profile and dashboard) are in `references/`. Tooling is in `scripts/`, which contains `validate.py`, `lint-tool-scope.py`, `orchestrate.py`, `deploy-managed-agent.sh` and `test-cookbooks.sh`.